Imagine a Claude Enterprise member whose daily costs add up to 12000 cents in one week and 42000 cents in the following week. That is 3.5 times as much, which trips a rule set at a multiple of three. The organization chooses the multiple, and it can respond by contacting the member or by changing their spend cap with the Spend Limits API call `POST /v1/organizations/spend_limits`. Both weekly totals come from daily rows of the Usage and Cost Analytics API, summed over the latest 7 days and the preceding 7 days after grouping on `group.actor.user_id`.